**Q: How do I tell which Claude connectors show a live app, and which ones are there?**

Look for the "Interactive" badge in Claude's Connectors Directory. It marks connectors that can display a live interface inside a conversation. Current interactive connectors include:

- **Amplitude** for viewing and interacting with analytics dashboards
- **Asana** for managing tasks and project boards
- **Box** for documents and files
- **Canva** for creating and editing designs
- **Clay** for managing contacts and outreach
- **Figma** for reviewing and annotating designs
- **Hex** for exploring data and notebooks
- **Slack** for drafting and sending messages

Anthropic is adding support for more over time, so check the directory for the badge if your tool isn't on this list.